A scheduled export, according to the discovery guide of the build-connector skill in Anthropic's small-business plugin, "is not a lesser option." The term covers a report or CSV that a system delivers automatically on a timetable. The guide lists what it avoids: tokens that expire, rate limits, vendor API changes and a per-task bill. For a once-daily need, it says, an export is often strictly better than a live integration. The guide also names two weaknesses, latency and a quiet failure mode, and points to section 3 of the skill's `paths.md` for the setup and the staleness check.